**`tools` in a Claude Agent SDK `AgentDefinition`**

The optional `tools` field is an array of tool names. It determines which tools are available to the subagent being defined, a subagent being a separate agent instance spawned by the main agent. Availability is not approval: a tool named in `tools` is not pre-approved by appearing there. When the field is left out, the agent inherits every tool that is available to subagents.

```python
from claude_agent_sdk import AgentDefinition

reviewer = AgentDefinition(
    description="Read-only code reviewer.",
    prompt="You review code and suggest improvements.",
    tools=["Read", "Grep", "Glob"],
)
```